**`role` and `content` in MCP sampling messages**

The `role` and `content` fields are mandatory in every Model Context Protocol (MCP) sampling message. Sampling is the feature through which a server asks the client to obtain an LLM completion. `role` MUST be `"user"` or `"assistant"`. `content` carries the message data as either one content block or an array of content blocks.

```json
{
  "role": "user",
  "content": { "type": "text", "text": "The message content" }
}
```

Sampling is deprecated as of protocol version `2026-07-28`, and new implementations SHOULD NOT adopt it.